An internal communications manager is drafting the launch plan for a company-wide AI tool and wants to know whether to expect enthusiasm or resistance on day one.

Cyera's experience included both. Joe Tustin, Cyera's Principal Technologist for Applied AI, said in a Q&A on claude.com that employee reactions to Claude covered "the whole spectrum." One group was already using Claude or some sort of AI, and once Cyera enabled access there was a huge spike in users. A second group, which Tustin called very interesting, saw a new tool and didn't trust it.

Everyone at Cyera has Claude access, with R&D primarily using Claude Code and everyone else using Claude Cowork. Tustin described hosting livestreamed sessions where people worked with Claude live on their problems.